A developer who wants to examine production errors, dig into stack traces or spot patterns across issues without leaving Claude Code can ask for these things in natural language. The connection to the developer's own Sentry environment that makes this possible comes from the Sentry plugin, which adds error monitoring and debugging to Claude Code.